The Claude Console lets a platform remove a customer's Enterprise Frontier Safeguards (EFS) eligibility mark directly: on the customer's user profile, the platform turns off **EFS eligible**. This is done after the customer's traffic has moved off EFS, and only for customers who won't be served with zero data retention (ZDR), which uses the same mark. The API offers an alternative, and the request for EFS is identical to the one that removes the mark for ZDR.